**First-time contributor here. I found some code someone else wrote that would suit anthropic-sdk-rust. Can I just fold it into my own contribution?**

Not mixed in with your own work. Section 7 (Third-Party Work) of the Individual Contributor License Agreement v2.2 for the Anthropic SDK for Rust lets you submit work that is not your original creation to Anthropic, PBC, separately from any Contribution (the agreement's term for your own original work). You identify the complete details of its source and of any license or other restriction you are personally aware of, including but not limited to related patents, trademarks and license agreements. You also mark the work conspicuously with this wording:

```
Submitted on behalf of a third-party: [named here]
```